When a Java service uses the Google managed offering of Claude Models on Google Cloud, and has Application Default Credentials available along with `CLOUD_ML_REGION` and `ANTHROPIC_VERTEX_PROJECT_ID` set in its environment, the Anthropic Java SDK can pick up all three with one call. Add the platform artifact next to the base one:

```kotlin
implementation("com.anthropic:anthropic-java:3.27.0")
implementation("com.anthropic:anthropic-java-vertex:3.27.0")
```

The call is `VertexBackend.fromEnv()`, and its result is passed to `.backend()` on `AnthropicOkHttpClient.builder()`. The alternative way to create the backend is `VertexBackend.builder()`.